Revoking outdated credentials is a step in restoring a self-hosted Claude Managed Agents database. The restored data contains the secrets that existed when the backup was taken, and the server can start using them the moment it boots. For each vault credential you replaced or removed after the backup, go to the service that issued it and revoke the earlier credential there.